A developer at a spare-parts search vendor is hunting for a switch that would turn on the new retention arrangement for just one Claude API workspace.

Access arrives more broadly than that. For a company with Legacy ZDR, accepting the Platform Zero Data Retention terms in the Verification Portal gives its workspaces access with zero data retention (ZDR) to the models that those terms cover. Once on, that access reaches every workspace without 30-day retention in the organization that serves end customers (the vendor's client companies). The Default Workspace is included.

The work therefore lies on the other side. The vendor sets up a workspace with 30-day retention for end customers who aren't eligible before sending their requests to these models. Accepting the terms too early can give ZDR to end customers who aren't eligible.